All three Claude Mythos versions (Claude Mythos 5, Claude Mythos 5.1 and Claude Mythos 5.2) accept a system instruction inserted mid-conversation on Microsoft Foundry (hosted on Anthropic) and on Claude Models on Google Cloud (Google managed). So do Claude Fable 5, Claude Fable 5.1, Claude Fable 5.2, Claude Opus 4.8, Claude Opus 5, Claude Opus 5.5, Claude Opus 5.6, Claude Sonnet 5.5, Claude Sonnet 5.6 and Claude Haiku 5.5. On these two platforms the instruction travels through the Messages API as a `role: "system"` message, a feature called mid-conversation system messages.